Read from top to bottom, `TASK_SPECIFIC_INSTRUCTIONS` in Anthropic's Python Acme Insurance chatbot for the Claude API begins with three static-context blocks: general company information, car insurance and electric car insurance. The sample conversations in `EXAMPLES` are fourth, and the rules in `ADDITIONAL_GUARDRAILS` are fifth and last. `IDENTITY`, the role string written for the system prompt, is not part of the list.

```python
TASK_SPECIFIC_INSTRUCTIONS = " ".join(
    [
        STATIC_GREETINGS_AND_GENERAL,   # 1
        STATIC_CAR_INSURANCE,           # 2
        STATIC_ELECTRIC_CAR_INSURANCE,  # 3
        EXAMPLES,                       # 4
        ADDITIONAL_GUARDRAILS,          # 5
    ]
)
```